**Shouldn't I roll the model forward myself before asking Claude for scenarios?**

I've always updated actuals by hand first and only then started on scenarios. I figured Claude would need the same prep from me.

You can hand that step to Claude. Begin your forecast prompt with "Pull the latest actuals into the driver model," and the forecast gets rebased on the period that just closed.

That instruction has two benefits. First, all of your scenarios start from one shared true-up, so base, upside and downside have an identical starting point in the newly closed numbers. Second, the planning cycle no longer sits idle until someone finishes a manual roll-forward, because the update happens as part of the same request that produces the scenarios.